At a solar-installation company, Claude shows up in four forms. The quoting site calls the Claude API through the Anthropic SDK, programmers work in Claude Code, an internal agent is built on the Agent SDK, and office staff use Cowork. The operations engineer wants visibility into all of them and assumes a single set of instructions applies.

The guidance is split by product. OpenTelemetry tracing for the Claude API and the Anthropic SDK, in its SDK and API forms, fits the quoting site. The other three products have their own monitoring guides:

- Claude Code monitoring: https://code.claude.com/docs/en/monitoring-usage
- Agent SDK observability: https://code.claude.com/docs/en/agent-sdk/observability
- Cowork activity monitoring with OpenTelemetry: https://support.claude.com/en/articles/14477985-monitor-claude-cowork-activity-with-opentelemetry

The engineer follows the matching guide for each product.